Among its sanity checks, the report-builder skill in Anthropic's Small Business plugin includes a guard against double-counting. The skill points out that a Shopify order and its Stripe settlement are one sale. If both Shopify and Stripe are connected, Claude is told to pick one of them as the revenue source and to note which one was chosen. The check happens after metrics are computed and before the owner sees them.